**I sketched my own "click and type on the desktop" tool with parameter names I like better than Anthropic's. Do I lose anything by using it instead of `computer`?**

You lose the trained-in schema. In the Claude API, `computer`, `browser`, `memory`, `bash` and `text_editor` have schemas published by Anthropic, and Claude has been optimized on thousands of successful trajectories that use those exact tool signatures. The published schema is the interface that the model already expects. Claude calls it more reliably, and recovers from errors more gracefully, than it would with a custom tool that does the same job.

The execution model is the same either way: your application runs the action and returns a `tool_result` block.